**Q: Which Anthropic Python SDK calls give me day-level activity summaries for the org, and which give activity for users?**

Two beta analytics methods cover this. For summaries, `client.beta.organization.analytics.summaries.list(**params)` sends GET /v1/organizations/analytics/summaries and returns `SyncPageCursor[BetaAnalyticsSingleDayActivitySummary]`. For user activity, `client.beta.organization.analytics.users.list(**params)` sends GET /v1/organizations/analytics/users and returns `SyncPageCursor[BetaAnalyticsUserActivity]`.

Watch the `analytics` segment in the second call. Without it you get a different method, `client.beta.organization.users.list(**params)`, which calls GET /v1/organizations/users and returns `SyncPage[BetaOrganizationUser]`, a different item type in a different page class.